Reviewing usage for a drone-mapping service, an engineer finds five hours of runtime on a session where the agent did nothing but wait for an outside server to stitch aerial photos. He had assumed that waiting would leave the session idle.

The stitching call ran as an MCP Task, a call that an MCP server can keep open past the usual MCP tool time limit in a Claude Managed Agents session with async tools (beta, header `managed-agents-2026-04-01`). For as long as an MCP Task runs, its thread keeps the status `running`, and runtime accrues.

Cost estimates should count the full duration of each task, which can be up to 24 hours. The agent can do other work in that time, such as drafting the survey report, instead of only waiting.